**Q: I'm worn out from approving action after action in Claude Code, but turning off all the checks makes me nervous. Is there anything in between?**

Consider auto mode, one of Claude Code's permission modes. In auto mode, a classifier reviews actions before they run, so you see fewer prompts while safety checks stay on.

The contrast is with `--dangerously-skip-permissions`, the flag used for unattended operation in a dev container. That flag skips the prompts and removes your opportunity to review tool calls before they execute. Claude can then modify any file in the bind-mounted workspace and reach anything the container's network policy allows. When your goal is fewer interruptions and you want checks kept in place, auto mode is the option to try instead of that flag.